**Old report link is dead. What happens now?**

In Anthropic's Claude for Financial Advisors plugin, the prescribed fix is a fresh report run, not an attempt to troubleshoot the link. This comes from `partials/rules/report-only-systems.md`, which governs portfolio systems that can look up values and run reports but return no structured holdings. When an advisor comes back to a report link that no longer works, Claude is told to run the report again. The rerun is confirmed with the advisor first, in the same way as the original run, because the rules treat running a report as a job in the system rather than a read.